The WisdomAI plugin in the Claude marketplace lists three tools with chat in their names and three named for reviewed queries. The chat tools are `new_chat`, `get_chat_result` and `cancel_chat`. The reviewed-query tools are `list_reviewed_queries`, `get_reviewed_query` and `delete_reviewed_query`. Together these six make up a quarter of the 24 tools shown on the WisdomAI listing.